**Q: A client moved departments and wants a different one of their Claude organizations to pay. Can't I just send a fresh approval link and have them pick it?**

That won't work while they're still linked. With Linked billing, the approval page offers only the organization that's already linked until the existing connection ends. Unlink the customer first, then send them to approve again with the same user profile and the same scope, and have the person approve for the other organization.

There's one shortcut: if the customer already unlinked your app on their Linked platforms page, skip your own unlink. Requests that bill them are refused from the unlink until you exchange the new approval's code. Claude Platform OAuth is a Beta Service that can change and might not be suitable for production use.